To learn whether an installed copy of Anthropic Sandbox Runtime (srt) is exposed to tampering by the commands it sandboxes, a developer has two signals. An install like `<project>/node_modules/` inside a writable project, which a sandboxed command can rewrite so that the next `srt` there runs the result unsandboxed, produces a warning in the `SRT_DEBUG` log. That warning is also returned to the caller by the function `checkDependencies()`.